**Live preview versus the arguments I actually execute (Claude tools, PHP)**

*An admin-panel builder wonders:* I'd like staff to watch Claude compose a tool call, then run the tool afterward. With the Anthropic PHP SDK, is one source of data good for both jobs?

*Answer:* Use two sources. For the preview, each `InputJSONDelta` (the delta type that carries tool input during a stream) exposes a raw fragment at `$event->delta->partialJSON`, which you can display immediately. For execution, pass every event to a `MessageAccumulator` and take the parsed tool input from the final message that `message()` returns.

The parsed version has one catch: when the input wasn't valid JSON, it comes back empty. Validate it before you run the tool. If you stream through `->beta->messages`, the delta classes are the `Beta`-prefixed ones in `Anthropic\Beta\Messages`.